A sparse but true practice profile is better than one forced into categories that don't fit: that is the reasoning behind how the Commercial Counsel plugin sets up lawyers in fields such as maritime, military justice, tribal court, pro bono panels, academic consulting, amicus-only work, public international law or international arbitration. These users describe what they do, for whom, in which jurisdictions and forums, and what the work looks like. Claude writes the profile from that free-form account and marks each template field as filled, adapted or left empty. The approach comes from the `cold-start-interview` skill of `commercial-legal` in Anthropic's anthropics/claude-for-legal.